A status-report agent should only read tickets from Linear, but connecting the tracker exposes far more actions than it needs. The developer's workaround is a prompt line begging the agent not to modify anything. Claude Managed Agents has a configuration-level answer on the `mcp_toolset`, the `tools` entry that grants access to an MCP (Model Context Protocol) server's tools.

Turn everything off with `default_config: {enabled: false}`, then switch on individual tools in `configs`. In this example, `list_issues` stands in for a tool name as the server reports it:

```json
{
  "type": "mcp_toolset",
  "mcp_server_name": "linear",
  "default_config": { "enabled": false },
  "configs": [{ "name": "list_issues", "enabled": true }]
}
```

This forms an allowlist: tools named in `configs` with `enabled: true` are available, and the rest stay disabled by the default.